**`logging/setLevel` removed by SEP-2575**

`logging/setLevel` is one of the Model Context Protocol (MCP) methods that SEP-2575 removes, and no replacement RPC is provided for it. The log level is instead specified per request, through the `io.modelcontextprotocol/logLevel` field in `_meta`. The removal belongs to a set of changes meant to simplify the protocol and align it with per-request capabilities. SEP-2575, titled "Make MCP Stateless", was created 2025-06-18 and reached Final status. It is kept as a historical record, and the current MCP specification is the authority.